**Where to learn tool-using LlamaIndex agents with Claude**

A Python developer who uses LlamaIndex and wants Claude to reason through a task while calling tools may have two kinds of tools in mind. One kind is a plain function, such as a calculator operation. The other is a query engine that answers questions from indexed documents, the pattern known as RAG (retrieval-augmented generation). Both cases are worked through in one Claude Cookbook notebook dated March 2, 2024. Its title is "ReAct agent", and it covers calculator function tools first and QueryEngine tools second.